**A login script that sets a variable and changes nothing**

Jonas, a Mac administrator at a publisher, wrote a login script that runs `launchctl setenv` to give `NODE_EXTRA_CA_CERTS` the path of the company's certificate file. Sessions in Claude Desktop on 3P (third-party inference) keep failing certificate verification.

A `NODE_EXTRA_CA_CERTS` value set with `launchctl setenv` has no effect on Claude Desktop. The variable has to go in the `env` block of Claude Code managed settings, which apply to the agent, the Claude Code engine that runs sessions. This requires Claude Desktop 4.16336.0 or later on macOS. In `/Library/Application Support/ClaudeCode/managed-settings.json`:

```json
{
  "env": {
    "NODE_EXTRA_CA_CERTS": "/Library/Application Support/ClaudeCode/corp-ca.pem"
  },
  "parentSettingsBehavior": "merge"
}
```

A device's first managed settings should include `parentSettingsBehavior`; in existing settings that key stays as it is. Jonas deploys the file, then quits and reopens Claude Desktop.